**Q: I'm staring at the Zoom Video SDK for Linux and there are dozens of interfaces. Is there some organizing idea, or do I just memorize them?**

There is one. The video-sdk skill of the Zoom plugin for Claude, which lives in the partner-built folder of Anthropic's knowledge-work-plugins repository, describes the Zoom Video SDK for Linux as following a hierarchical singleton pattern. A single root object, `IZoomVideoSDK`, sits at the top, and you reach the other objects by walking down from it through getter methods: the session, the session's users, each user's raw data pipes, and the feature helpers for audio, video, chat and so on. The skill says that understanding this hierarchy "is the key to navigating the entire SDK," so learn the tree first and look up individual methods within it.